**Okta SSO/SCIM email mismatch**

An Okta SSO/SCIM email mismatch occurs when Okta sends Claude one email value during SCIM provisioning and a different one during single sign-on (SSO). Claude relies on email as the primary identifier for pairing an SSO login with a provisioned seat, and the two values must match as exact strings. Okta sets the two up independently: SCIM mappings sit on the Provisioning → To App tab, while SAML or OIDC settings sit on the Sign On tab. Each can read a different profile field. The problem applies to Enterprise plans and Console organizations that use SCIM provisioning.